**Q: The analyzer in my Claude eval loop came back with no diff at all, only a note that any fix would be "inside the noise." Did it fail at its job?**

That is one of its valid answers. A hill-climbing analyzer subagent finds the train cases doing worst on the target metric, plus a couple doing best for contrast, and names the single behavior that most often costs the metric. Normally it then proposes one concrete change as a unified diff, which may touch several places as long as every hunk serves that behavior.

If even a full fix would land inside the noise floor (the metric's chance variation between runs), the analyzer is supposed to say so instead of proposing a change.